**Allowed extensions** is where a Claude Team or Enterprise organization builds its desktop extension allowlist. It is in **Organization settings > Connectors**, under **Desktop extension allowlist** or, on some Enterprise plans, **Claude Desktop**. Select **Add desktop extensions**, pick an extension, and select **Add to your team**, repeating for every extension to allow, including uploaded ones. Then turn on the **Limit the desktop extensions that your team can install on their desktop.** toggle. Claude shows **Allowlist enabled.**